**Q: I want to cap a Claude Managed Agents session at $25. I believe the amount is in cents, so "2500". Is that right?**

That's right. `amount` is whole US cents written as a string, and `USD` is the only accepted currency:

```json
{"budget": {"type":"limit","max_list_cost":{"amount":"2500","currency":"USD"}}}
```

A budget is an optional per-session spend cap, and it can be set only at session create. Spending is priced at public list cost, covering tokens, web searches and running time, not at your contracted price. The check happens between model requests, so a session can overshoot the cap by the request that is in flight.